An engineer at a shipping company maintains the internal staff portal. Managers keep asking her which employees have taken Anthropic's training on Claude, and so far she has answered by collecting screenshots from colleagues and pasting names into a spreadsheet.

The courses in question live on Claude Academy (academy.claude.com), Anthropic's site of courses on using Claude. Each time one member has a record in one course, that record is called an enrollment. A member who has records in three courses therefore has three enrollments.

For a Claude Enterprise organization without HIPAA readiness enabled, the Admin API lists the organization's Claude Academy enrollments. The portal can read that list and show who took which course and who completed it. The engineer needs an Enterprise Admin API key with the `read:academy` scope, and with it the portal gets its data straight from Anthropic's records.